A cloud administrator at a furniture maker gets a request: grant access to the program that collects agent jobs and runs cut-list scripts on factory servers. The developer has suggested an admin role "to be safe" and attached a key generated in the Console.

The company uses Claude Managed Agents (beta) with a self-hosted environment on Claude Models on Google Cloud (Anthropic managed). The program is the worker, which developers write themselves on this platform. It authenticates with Google Cloud credentials; the Console-generated environment key will not work there.

The role it needs on the project is `roles/claude.user`. Granting `roles/claude.admin` would also function, but it adds organization-level access beyond what the worker requires. The administrator grants `roles/claude.user`, keeping in mind that this role spans every workspace in the project.